**Why does Claude in Chrome ask before opening a site, and can I cut down the prompts?**

*I use the extension on Salesforce all the time. I thought approving site access over and over was unavoidable. Is it?*

Repeated approvals are avoidable for sites you trust. Claude in Chrome asks for permission before visiting new sites, which is why you see those prompts. You can grant site-level permissions for a trusted website, and Claude will then work there without asking for repeated approvals. The grant applies to those specific domains. For a call-logging workflow, that could mean granting permission for Google Calendar and Salesforce, while Claude continues to ask before it visits a new site.